An invoice parser on Claude Opus 5.5 relies on the API to make replies match a schema, so it has no checking code of its own. The organization's account is set up with customer-managed encryption keys (CMEK), and the developer is moving the parser to Claude Fable 5.2.

The feature that the parser depends on is structured outputs, requested through `strict: true` and `output_config.format`. In a CMEK organization, Claude Opus 5.5 supports structured outputs and Claude Fable 5.2 doesn't.

For each request moved to `claude-fable-5-2`, remove `strict: true` and `output_config.format`. The schema check then becomes the application's job, so the developer validates the output in code before an invoice record gets saved. This restriction is specific to organizations with customer-managed encryption keys.